**Decision guide: tool, bash or generated code in the Claude Agent SDK**

The Claude Agent SDK rests on one key design principle: give an agent a computer so it can work like humans do. Anthropic says that tools to run bash commands and to edit, create and search files let Claude read CSV files, search the web, build visualizations and interpret metrics. Its article "Building agents with the Claude Agent SDK" (September 29, 2025) describes several ways for an agent to take action, and three questions help sort work among three of them.

**Is this a primary action the agent should take?** Define it as a tool. Anthropic calls tools the primary building blocks of execution. They are prominent in Claude's context window, so they are the primary actions Claude considers when deciding how to complete a task. That prominence is also why Anthropic advises designing them to maximize context efficiency. In the article's example email agent, `fetchInbox` or `searchEmails` might be such tools.

**Does the work call for flexibility?** Use bash, which Anthropic describes as a useful general-purpose tool for flexible work on a computer. If a user of the example email agent has important information in an attachment, Claude could write code that downloads the PDF, converts it to text and searches it.

**Is it a complex operation that must be performed reliably?** Consider code generation. Anthropic says the SDK excels at it and describes code as precise, composable and infinitely reusable, which makes it an ideal output for such operations. The question it recommends asking is: "which tasks would benefit from being expressed as code?"